**Which Claude Tag connection a task calls for**

The job a team wants Claude to do in Slack points to the kind of tool an admin should link for the channel, which Claude Tag calls a connection. Finding answers in documents uses knowledge and docs (Google Drive, Notion, Confluence). Turning threads into tickets and tracking projects draw on issue tracking (Linear, Jira, Asana). Data questions with charts use a data warehouse (BigQuery, Snowflake). Deal and account state comes from go-to-market tools (Salesforce, HubSpot, Gong). Watching alerts relies on monitoring (Datadog, Sentry, PagerDuty), and fixing bugs relies on the code connection, GitHub.